**What sort of work fits a Claude Tag channel where people use only their own connectors?**

Closely supervised work, according to Anthropic. A personal connector is a tool linked to one member's Claude account and used for that member's requests in the Slack channel. Anthropic's example is collaboratively drafting an RFP response, which may require pulling data from pricing or other sensitive sources that are not provisioned to the entire channel. A warning goes with that example: anything Claude posts is visible to everyone in the channel. Review mode lets the requester see a response before the channel does.